**December 14, 2026 and the claude.ai/design site**

December 14, 2026 is the date until which Anthropic said the site at claude.ai/design stays up. That address is the standalone home of Claude Design, a product Anthropic moved into Claude itself. Its changelog summarized the timing by saying that "standalone Claude Design folds into Claude by December 14," in the entry that also announced Claude Docs, Slides, and Design leaving beta.